**Decision guide: which GitLab token to give Claude Tag**

Claude Tag's GitLab connector stores a single access token. Claude uses it, through the GitLab REST API, for reading and searching projects, managing issues, commenting on merge requests, and checking pipeline status. Two choices shape that token: its type and its scope.

*How much of GitLab does Claude need to reach?*

- **Several groups:** use a personal access token from a dedicated service account, meaning a GitLab account created for Claude. This is the recommended option, because one identity then covers every group that you add the account to.
- **One group only:** a group access token also works.
- **One project only:** a project access token also works.

*Should Claude be able to change anything?*

| Need | Scope to grant |
| :- | :- |
| Read and write | `api` |
| Read-only | `read_api` |

A team that wants Claude only to search projects and report on pipelines can choose `read_api`. A team that also wants Claude to write, for example to leave merge request comments, needs `api`.

Whichever type you pick, it is entered in the same place: the connector form's field named **Claude's personal access token**, which accepts personal, project and group access tokens alike. Expect the token to start with `glpat-`.